**Question:** I'm building a helper that reads pages from our product's website using web fetch on the Claude API. How do I say which sites it may or may not pull from?

**Answer:** Two fields on the `web_fetch_20250910` tool entry handle this in the Messages API. The `allowed_domains` field is a list of domains to allow fetching from, and `blocked_domains` is a list of domains to block fetching from. Both are optional arrays of strings, and either may be null. For a helper meant to read your product's site, name that domain in `allowed_domains`. If you would rather shut out particular sites, name them in `blocked_domains`. This entry for the `tools` array of `POST /v1/messages` allows one domain:

```json
{
  "type": "web_fetch_20250910",
  "name": "web_fetch",
  "allowed_domains": ["example.com"]
}
```